**Rendering a check for understanding as Claude slides**

The `k12-check-for-understanding` skill, published in Anthropic's `anthropics/k12-teacher-skills` GitHub repository, builds a formative check of one to three items for a math standard, together with a teacher guide. One of its files, `rendering/claude-artifact.md`, covers the case in which Step 5 of the skill has found a Slides type. On that path the check is delivered as a slide deck for the teacher to project, and the teacher guide is delivered as a Claude Doc.

The skill keeps content and format apart. A second file, `references/output.md`, remains in charge of content even when the output is slides. It fixes the items, their exact wording and their order; it limits what a figure's description may say; it lists the sections of the teacher guide; and it rules out provenance. That same file also defines file names, styles and HTML templates, but those belong only to the file path, where the check is written out as `.html` files. A slide deck does not use them.

Format on the slides path comes from the Slides type. Claude is told to create the deck from that type, to give it the topic as its title, and then to write and format it according to the Slides type's own instructions.

The skill adds one layout rule of its own. Every item gets a slide to itself, holding the prompt, any figure, and the answer choices, set large enough to be read from the back of the room. The deck carries nothing beyond that, so it has no answers and no notes for the teacher.